**For my cost model I've been treating cached Claude tokens as one flat rate for every model. Is that right?**

It isn't. Claude API prompt caching prices writes and reads separately, each relative to the base input token price.

Writing to the cache with the 5-minute lifetime costs 25 percent more than base input tokens. Writing with the 1-hour lifetime costs 2x base input tokens. Reading from the cache, also called a cache hit, costs a fraction of the base input token price, and that multiplier is set per model.

Your spreadsheet therefore needs a write rate chosen by lifetime and a read multiplier looked up for each model you call. No single read figure is valid across all Claude models.